Halfway through a working session, Tom fixes a typo in the automatic check his plugin runs before file writes. He saves the file, asks Claude Code to write something, and the old behavior is still there.

According to the hook-development skill in the plugin-dev plugin, this is expected. Hooks, the scripts and prompts that run on Claude Code events, are loaded when a session starts and cannot be hot-swapped. Editing `hooks/hooks.json` won't affect the current session, newly added hook scripts won't be recognized, and changed hook commands or prompts won't update.

Changes to hook configuration require restarting Claude Code. Tom needs to exit the session and run `claude` again, and his corrected hook will load when the new session starts.